Choosing a first monthly cap for a Claude Tag pilot can't rest on per-task prices, since no such guidance is published. Set a spend limit you're comfortable with for month one, then adjust it after watching the per-channel usage breakdown at `claude.ai/admin-settings/usage/claude-tag`. That breakdown reads $0.00 if a promotional credit covers the pilot's usage. The figures to track are then at `claude.ai/analytics/claude-tag`, in the **Spend by channel** table, under **List price**.